**A Claude Code plugin's manifest over its lifetime**

The plugin-structure skill in the plugin-dev plugin of anthropics/claude-plugins-official has a reference for `plugin.json`, the manifest that describes a plugin. Its recommendations can be arranged by the stage at which they apply.

**While laying out the plugin.** Stay with the default component locations where possible, since that keeps configuration small. Group related components in a logical way. Any custom path should be documented with an explanation of why the layout is non-standard, and path resolution should be checked on multiple systems.

**Just before publishing.** Complete the metadata so that every field is filled in. Check the manifest with validation tools. Install the plugin cleanly and confirm that it runs without the development environment it was built in.

**With each later change.** Bump the version according to semantic versioning, the MAJOR.MINOR.PATCH scheme in which MAJOR marks breaking changes, MINOR marks backward-compatible new functionality and PATCH marks backward-compatible bug fixes. Under that scheme, a bug fix to a plugin at `2.3.1` would produce `2.3.2`. Record the change in a changelog, which tracks version history.

**When functionality shifts.** Update `keywords` so that they reflect new functionality, and revise `description` so that it still matches what the plugin can actually do.

**Throughout maintenance.** Update the repository links so that the URLs in the manifest stay current.